**404 on the eligibility list and 403 on marking: is our EFS setup broken?**

*Our customers apply for Enterprise Frontier Safeguards with Anthropic themselves. I figured we'd still need to pull the eligibility list and flag each of them, but the newest list version gives a 404 and marking gives a 403. How do I fix both?*

You don't need to fix either. When your customers apply to Anthropic directly for Enterprise Frontier Safeguards (EFS), your platform doesn't receive the eligibility list and doesn't mark customers as eligible.

In that arrangement, the 404 error on the request for the newest list version is the expected response, and so is the 403 error on a request that marks a customer. These two errors call for investigation only if your customers don't apply to Anthropic directly.